**Telling tool calls apart by origin in Managed Agents on Amazon Bedrock**

The kind of tool an agent uses decides which event the beta endpoint `GET /anthropic/v1/sessions/{session_id}/events` returns. A call to a custom tool shows up as `agent.custom_tool_use`. When the tool comes from an MCP (Model Context Protocol) server, the type is `agent.mcp_tool_use`. For a built-in agent tool, look for `agent.tool_use`. The agent's replies in the conversation are separate from all three and arrive as `agent.message`.